**I added an allow entry in Claude Tag ten seconds ago and Claude still can't reach the host. I figured rules only load for fresh Slack threads, so should I start one?**

Wait a little instead. Changes to a Bundle's domain entries, the rules that allow or block Claude's requests to hosts, take up to about a minute to arrive, and they reach existing Slack threads as well as new ones. At ten seconds, the change may simply not have landed yet.

The same behavior matters when you tighten access: work already in progress is affected, so a new block or a narrower method list applies to ongoing threads too. The Claude Tag API is a beta offered only to Claude Enterprise organizations.